Each time a sales call begins, a freelancer's Zoom note-taking service tries to connect twice. His server receives Zoom's notification, does its setup work, and only then sends a reply.

The order is the problem, according to the zoom-rtms skill in the partner-built Zoom Plugin (anthropics/knowledge-work-plugins repository). Zoom Realtime Media Streams (RTMS) is event-triggered: the backend waits for a start webhook, such as `meeting.rtms_started`, before handling a stream. The skill says the webhook handler must respond with 200 immediately, before any processing. A delayed response makes Zoom retry the webhook, and the retry leads to duplicate connections.

The fix is to reverse the two steps: send the 200 response first, then begin the setup work. The skill lists this first among the most common RTMS issues and sends "Duplicate connections" questions to the webhook response timing part of `troubleshooting/common-issues.md`.